# How to Fill In the Zoom Probe SDK Variables

This procedure follows the "Cross-Product Environment Variables (Hub)" file in the general skill of the Zoom plugin, a partner-built Claude plugin in the anthropics/knowledge-work-plugins GitHub repository. The hub names four `.env` keys for the Zoom Probe SDK, and none of their values is looked up in Zoom Marketplace.

**Step 1: Skip the credentials for core diagnostics.** The hub notes that the Probe SDK's core diagnostics require neither Zoom OAuth credentials nor Marketplace credentials.

**Step 2: Point to the hosted assets.** Set `PROBE_JS_URL` and `PROBE_WASM_URL` from the Probe SDK assets that your own app or your CDN (content delivery network) hosts. Bundler output paths are the alternative origin that the hub gives for these two values.

**Step 3: Set the domain and the timeout.** The values of `PROBE_DOMAIN` and `PROBE_CONNECT_TIMEOUT_MS` come from product policy together with the Probe SDK diagnostics configuration.

With placeholders, the four entries look like this:

```bash
PROBE_JS_URL="from_hosted_assets_or_bundler_output"
PROBE_WASM_URL="from_hosted_assets_or_bundler_output"
PROBE_DOMAIN="from_policy_and_diagnostics_config"
PROBE_CONNECT_TIMEOUT_MS="from_policy_and_diagnostics_config"
```

**Step 4: Check the product reference.** The hub is a normalization map of keys shared across Zoom products, and it leaves product-specific details to each product skill's own `references/environment-variables.md` file. For the Probe SDK, the hub links to `../../probe-sdk/references/environment-variables.md`, and that file is the place to consult for details beyond the key names and their origins.